Nadia leads a support team and wants her Google Doc of refund rules available in a Claude project. When she opens the project's add menu, the option she needs is dimmed and can't be selected. It shows **Only accessible from private projects**.

That message comes from a rule of the Google Drive connector: Drive files can be added only to a private project, and Nadia's project isn't private. In a private project, the steps are:

1. Open the project.
2. In the **Files** or **Context** section, select **Add** or the **+** button, whichever appears.
3. Select **Drive**.
4. Search for the file, paste its Google Drive URL, or select it from the list.

The refund rules then appear in that project's knowledge, where Claude can use them in every chat in the project.